**Labeling the side panel in a mortgage calculator**

"Full transcript of the AI's thoughts" reads the draft heading above a live panel in a home-loan comparison site. The developer is building the panel by following Anthropic's "Streaming thinking summaries" example for the Claude API and wants the label to be accurate before launch.

The heading overstates what the example puts on screen. The text that it shows the user as it arrives is a summary of Claude's thinking. After that summary, the example shows the answer.

A panel built this way should therefore be named for what it holds, such as "Summary of Claude's thinking." The developer renders the summary there as it streams in and reserves a separate area for the loan comparison, which is the answer that comes afterward.